Fatima is standardizing labels across her fintech employer's automation. One entry that grants a pipeline its Anthropic tokens should be called "Prod Deploy Pipeline", and her corrected second attempt returns a 409.

The entry is a federation rule, and its label is the `name` field in the Claude API's Update Federation Rule endpoint, `POST /v1/organizations/federation_rules/{federation_rule_id}`. The value is a slug identifier of 1 to 255 characters made of lowercase letters, digits and hyphens, so capitals and spaces don't fit. It must also be unique within the organization, and a duplicate name returns 409. Another rule already holds `prod-deploy-pipeline`, so she picks a free slug:

```json
{"name": "prod-deploy-pipeline-eu"}
```

On well-known shared issuers such as GitHub Actions, a rename must also include a conforming `match` if the stored one doesn't yet constrain tenant identity.